A cease-and-desist letter or a takedown is not supposed to be drafted automatically at the end of an infringement triage. Claude may offer one, through `/ip-legal:cease-desist` for the letter or `/ip-legal:takedown` for the takedown, provided the practice posture supports assertion. Alongside any such offer, the ending contains recommended next steps and, for a user whose role is non-lawyer, the non-lawyer gate. This is the final step of the infringement-triage skill in Anthropic's ip-legal plugin, within claude-for-legal.